Oliver builds software for a travel agency and has agents set up in Managed Agents. His Rust backend now has to open a session for each trip-planning job, look it up, change it, list sessions and tidy up afterwards.

The Anthropic Rust SDK handles Managed Agents sessions through the beta resource `client.beta().sessions()`. Four methods return a `BetaManagedAgentsSession` when awaited: `create(SessionCreateParams)` (`POST /v1/sessions`), `retrieve(SessionRetrieveParams)` (`GET /v1/sessions/{session_id}`), `update(SessionUpdateParams)` (`POST /v1/sessions/{session_id}`) and `archive(SessionArchiveParams)` (`POST /v1/sessions/{session_id}/archive`). Listing uses `list(SessionListParams)` (`GET /v1/sessions`), which returns `Page<BetaManagedAgentsSession>`. For tidying up, Oliver has both `archive` and `delete(SessionDeleteParams)`. The latter sends `DELETE /v1/sessions/{session_id}` and returns `BetaManagedAgentsDeletedSession`, a separate type.